While a three-part video renders, a social media manager at a bakery chain wants to know how far along it is without having to click a button each time a part finishes. The confirmation rules of the QuickDesign skill (the `confirmation-rules.md` file in the quickdesign plugin, anthropics/claude-plugins-community repository) cover this. They tell Claude not to use `AskUserQuestion`, the tool that puts a clickable set of options in front of the user, for mid-flight progress updates. The example given is "Seg 2 done, moving to Seg 3", where a segment is one clip of a multi-segment video. The stated reason is that such messages "are status, not decisions." Nothing in them asks the manager to pick between alternatives, so Claude is to report them as ordinary text and keep the picker for real choices, such as which video model or transition style to use.